**Q: I've run SSO integrations for years, but our Claude for Government sign-ins are being refused and the tenant Readiness page mentions an email attribute. Is this on Anthropic's end?**

It's yours to fix. The check **Fix the identity provider's email attribute** on the tenant admin portal's Readiness page means that sign-in attempts failed because no email address arrived from your identity provider. A tenant administrator has two places to correct it. The first is the sign-in configuration in the identity provider itself. The second is **Attribute mapping**. The Readiness page, at **Settings > Readiness**, is where you see this check alongside the other tenant-level ones.